`shared/latency-optimization/search.md` is the reference the claude-api skill provides for weighing many latency changes against each other on an eval, the project's check of answer quality. It is one of three reference files that accompany the `latency-optimize` workflow, which shortens time per completed task in a Claude application. An agent reads it when that kind of comparison is needed and not before. Billed runs in the comparison need the user's yes, and a named budget covers only the runs that fit inside it.